**When a customer's request leaves something out, what does Claude for Manufacturing's intake skill actually write down? Surely more than the name of the blank field?**

Yes, it records more. The `customer-inquiry-intake` skill in Anthropic's Claude for Manufacturing plugin logs fields that nobody stated in a missing register, and each entry holds four things: the line, the field, why it matters, and where it should have come from. The last two make the entry actionable. The skill's registers reference calls a bare "Packaging not stated" a complaint, and contrasts it with this version: "Packaging not stated — anodized parts ship with interleaving and that is unpriced if we do not know; it should have been on the customer's terms page". Written that way, the reference says, the entry is a question that answers itself half the time.